The `mcp-proxy` log shows whether a test tool call passed through a Claude Enterprise MCP tunnel. Read it within 2 minutes of the call, filtering for `request completed`, with the cluster context, name and directory of the install being tested. On Helm:

```bash
kubectl -n mcp-tunnel logs -l app.kubernetes.io/component=gateway \
  -c mcp-proxy --prefix --tail=-1 --since=2m | grep "request completed"
```

On Docker Compose:

```bash
docker compose logs --since 2m mcp-proxy | grep "request completed"
```